**Do I have to log in to Google again for every new Claude chat where I want to use my Drive?**

No, you connect Google Drive once, from your connector settings. From then on, Claude can use the Google Drive connector in any conversation where you turn it on.

To turn it on, select **+** at the lower left of the message box, find **Google Drive** under **Connectors** or **Plugins**, and switch it on. Being connected also lets you choose files yourself: you can pick Drive files to add to a chat or to a project's knowledge, where every chat in that project can use them. Only private projects accept Drive files.